**Q: How do I confirm that a particular laptop is actually sending prompts and tool inputs to our collector? I don't want to just trust the config.**

Send a test prompt and search the log files that your OpenTelemetry Collector stores. On the device running Claude Desktop on third-party (3P), start a new task or a new Code session and send:

```
Run this command: echo laptop1-capture-check
```

Approve the command if Claude asks. Then search the stored files for `laptop1-capture-check` to see whether what the person typed and the input of Claude's tool were captured.

For every check, swap `laptop1` for a new name made of letters, digits, and hyphens, in both the prompt and the search. That way the search finds only the lines from that check.